A fifth-grade teacher has just agreed with Claude on which idea in her fractions standard to probe, and she wonders how the questions get from that idea to the page. In the `k12-check-for-understanding` skill, from Anthropic's k12-teacher-skills repository, that work is Step 4, "Build the check." The skill sends Claude to the build section of the subject file, which for math is `references/math.md`.

That build section has five parts: coherence-map analysis, documented student errors prioritized against the confirmed learning component (the one separable idea within the standard that the teacher approved), the misconception-to-stem map, item design by rigor, and teacher-facing notes. The result is a check of one to three items whose wrong answer choices come from documented student misconceptions, along with a teacher guide for reading the responses.